On the morning after a publishing company's Claude seats were converted, the help desk fills with the same complaint: nobody can use Claude. Olu, the admin on duty, recalls that a predecessor once set the company's add-on spending to zero to prevent surprise charges.

That old setting is the likely cause. A $0 org-level spend limit previously set on usage credits persists through the Claude Enterprise seat migration from Standard and Premium seats. Because the org-level limit applies to all consumption after migration, $0 blocks all access, and users may be blocked immediately.

When users lose access unexpectedly after this migration, the org-level spend limit is the first thing to check. Olu opens Organization settings → Usage, looks at the organization's limit, and raises it if it reads $0.